Questions about sessions, generated types, conversation transcripts or on-device tools in a Swift app that uses Claude for Foundation Models (beta) are questions about Apple's framework. Apple's Foundation Models documentation answers them, under `LanguageModelSession`, `@Generable`, `Transcript` and `Tool`. A question about the Messages API that the package calls underneath belongs to a different reference, the Claude API reference.